The Deel plugin for Claude, which connects Claude to a user's Deel account, includes these contract tools in its Claude marketplace listing:

- `create_a_new_contract`
- `create_contract_for_eor`
- `amend_contract`
- `get_contract_payment_dates`

By their names, two of them create contracts, one amends a contract and one retrieves a contract's payment dates. EOR in the second name is the abbreviation for employer of record. Managing contracts is among the tasks that the listing says users can do in natural language.